`agent-memory-2026-07-22` and `managed-agents-2026-04-01` are examples of beta headers, which on Claude Platform give access to experimental features and new model capabilities before those become part of the standard API. Both relate to memory stores, the beta cross-session memory of Claude Managed Agents. The first is required for store requests on the Claude API, Claude Platform on AWS, and Claude Models on Google Cloud (Anthropic managed), where combining the two returns a 400 error. Amazon Bedrock requires the second.